`shopping-agent/agent.yaml`, found inside `shopping-agent/managed-agents` in Anthropic's commerce-agents repository, is the Managed Agents manifest for the shopping agent. It sets the model and the effort, and it declares 5 skills, 13 storefront tools and 7 presentation tools. Beside it sits `shopping-agent/system.md`, the system prompt. That prompt is derived from `shopping_agent.prompt.build_static_system`, and its header lists what differs from the output of that function.